Four details get GitHub code in front of a Claude Managed Agents (beta) agent: the repository's address, the path where it should appear, a token and a branch. A TypeScript client gives them as `url: "https://github.com/owner/repo"`, `mount_path: "/workspace/repo"`, `authorization_token: process.env.GITHUB_TOKEN` and `checkout: { type: "branch", name: "main" }`. They are supplied when the session starts, as one object in the `resources` array of `client.beta.sessions.create`, and that object's `type` is `github_repository`.